`spend_summary` is a field in the response of the Claude API's beta Get Spend Limit Increase Request endpoint (`GET /v1/organizations/spend_limit_increase_requests/{spend_limit_increase_request_id}`). While the spend limit increase request is `pending`, the response includes this summary as live data. It is the summary for the requester, taken at the request's period. The live behavior is stated for the `pending` state specifically.